Skills in Claude are the personalization feature to use for three purposes. They adjust the tone and format of Claude's responses. They apply communication patterns drawn from the user's own writing or preferences. They also add specialized capabilities for particular tasks or topics. In general terms, a skill adds a specific behavior or capability to conversations with Claude.